Switching to another Claude model does not unlock newer web fetch versions on a Microsoft Foundry deployment hosted on Azure, because the restriction there is not about models. Retrieval of webpages and PDFs is available through the Messages API for all models. What is fixed is the `type` field of the `web_fetch` tool entry, so dynamic filtering, response inclusion and cache bypass stay unavailable whichever model runs. In Python:

```python
tools = [{"type": "web_fetch_20250910", "name": "web_fetch"}]
```

The single supported type is `web_fetch_20250910`.